**Q: Duplicate or out-of-order Zoom webhooks: how does the Zoom plugin's sample cope?**

The `projectEvent` example in the partner-built Zoom plugin (anthropics/knowledge-work-plugins), which applies webhook events to stored meeting state, guards against both. Duplicates are caught with a dedupe key built from the event name, `event_ts` and the meeting object's `uuid` or `id`; an event whose key was already seen is skipped, and dedupe entries are stored for 86400 seconds. Late arrivals meet a stale event guard: when an event's `event_ts` is older than the `lastEventTs` in the stored state (`current`), it is marked stale and skipped.

```ts
const dedupeKey = `${evt.event}:${evt.event_ts}:${evt.payload?.object?.uuid || evt.payload?.object?.id || 'unknown'}`;
const seen = await dedupe.get(dedupeKey);
if (seen) return;

// after loading current state
if (evt.event_ts < current.lastEventTs) {
  await dedupe.put(dedupeKey, { stale: true }, 86400);
  return;
}
```